An industry analyst preparing a briefing on automation vendors needs a short, attributable statement of where one of them says it is heading with AI and how much its model provider matters to the plan.

For Tines, the workflow automation platform built with Claude in Amazon Bedrock, Anthropic's case study has such statements from Stephen O'Brien, who leads the Product team. "We see Tines as being a core solution that enables businesses to harness the full power of AI," he said. On the company's aim, he said: "Our goal, quite simply, is to maximize enterprise AI adoption and drive unparalleled return on customers' investments in AI." He also spoke of the partnership: "Our work with Anthropic is essential in this regard and we can't wait to see where it goes next." These are Tines' stated ambitions.